Before dropping the `files-api-2025-04-14` beta header from a PHP project that uploads files to the Claude API, check which SDK release is installed. The Files API has left beta, but calling `$client->files` with no beta header depends on a recent enough client library. For the Anthropic PHP SDK, that threshold is 0.43.0 or later, so a project on an older release needs an upgrade first.